**"Summarize from here" in Claude Code**

"Summarize from here" is an option in the Claude Code message selector. It allows partial conversation summarization, which means summarizing only a portion of a conversation instead of all of it. Claude Code added the option to the message selector in version 2.1.32, which was released on February 5, 2026.